**Worked example: reviewing a draft with the math-olympiad presentation guide**

Suppose a competition problem asks about $n=3$, and a solution has already been verified correct. In the math-olympiad skill from Anthropic's claude-plugins-official repository, such a proof goes to a fresh presentation agent, which checks it against the anti-patterns in `presentation_prompts.md`. Imagine that the draft has three features.

*The draft proves the result for all $n$.* The agent asks what the general case contributes. If it brings no insight and only adds indices, it fits the guide's definition of unnecessary generality, and the agent flags it as something to fix.

*The argument then breaks into five cases.* Nothing says why five are needed or how they differ from one another. The guide calls this an unlabeled case split. The agent names the cases and announces at the start which of them carries the content.

*One case is a full page of computation.* Nowhere does it say "it suffices to show" or "we are reduced to". These phrases are signposts, markers that tell the reader what the computation is aiming at, and their absence is the anti-pattern called missing signposts. The guide's objection is that a reader shouldn't have to reverse-engineer the strategy, so the agent inserts the markers.

The rewritten proof goes into the skill's LaTeX template, where each step has a number and a name:

```latex
\begin{proof}[Proof of Theorem]
\textbf{Step 1: [Descriptive name — what this step accomplishes].}
% e.g. "Reduction to the compact case." / "The key invariant."
```